Every morning, a data analyst named Wen launches Claude Code and sees a warning that names two places her login details could come from and ends with `auth may not work as expected`. She connects through her employer's LLM gateway, the proxy that sits between Claude Code and the model provider, and has been ignoring the message.

The warning means two credential sources are set at once. Older Claude Code versions word it differently: `Auth conflict: Both a token (SOURCE) and an API key (SOURCE) are set`. Wen's fix is in the warning text itself. She decides which credential she wants, here the one her gateway team issued, and follows the step the warning lists for that credential.